**The log-leave confirmation line**

The log-leave skill in Anthropic's employment-legal plugin ends by having Claude confirm the new leave register entry in a single line. The template is:

> "Logged. [Employee/Role] — [Leave type] — [Jurisdiction] — started [date]. First deadline: [what it is and when]. Leave tracker will alert automatically."

That line identifies the leave, states the first deadline along with its timing, and tells the user that alerts will come from the leave tracker.